**Turning off the iOS Simulator pane for a whole organization**

To remove both the iOS Simulator pane (public beta in Claude Code Desktop on macOS) and Claude's simulator tools for an organization on a Team or Enterprise plan, an Owner can use claude.ai. Go to https://claude.ai/admin-settings/claude-code, which is **Organization settings > Claude Code**, and switch off **Mobile simulators**, provided that toggle appears for you. One limit matters: shell commands remain available to Claude afterward, so `xcodebuild` and `xcrun simctl` can still be run.